**Deploying Claude for Outlook without consenting to a multi-tenant app**

Some organizations have a policy against granting consent to third-party multi-tenant applications, yet Claude for Outlook must reach mail and calendar data through Microsoft Graph. Such an organization can still deploy the add-in. It registers a single-tenant Entra application of its own and gives that application the same delegated Graph permissions (`Mail.ReadWrite`, `Calendars.Read`, `User.Read`, `offline_access`). The admin then passes the new application's client ID to the setup wizard, which generates the manifests, as `graph_client_id`.